**Hoping to avoid the always-enforced history check by picking Claude Sonnet 5.6 or Claude Opus 5.6 over Claude Fable 5.2. Does that work?**

It doesn't. Claude Opus 5.6 and Claude Sonnet 5.6 are subject to the preserved-thinking prefix check on every account, just as Claude Fable 5.2 and Claude Mythos 5.2 are. The prefix check verifies that the conversation before a replayed `thinking` block has not been edited.

The evidence differs between the two groups. Claude Fable 5.2's behavior was observed on 2026-11-25 on the Claude API, while the rule for the two 5.6 models has not yet been observed directly. Plan for the check to apply to your account on all four models, and keep the history free of edits to earlier content.